**Q: I've only heard of Vercel's Chat SDK in connection with Slack bots. So I assume I have to register a Slack app and set up a tunnel before I can try Anthropic's Chat SDK × Claude Managed Agents quickstart?**

You don't. The README of that quickstart (`managed-agents/chat-sdk` in anthropics/claude-quickstarts) describes the Chat SDK as a universal chat layer: one type-safe handler and 15+ adapters, from Slack and Teams to Discord and WhatsApp. This demo uses the web adapter, which leaves no chat platform to register with. You create no Slack or WhatsApp app, verify no webhook and run no tunnel. Anthropic auth is the only credential it needs.